**What are the underscore methods on Anthropic Java SDK responses?**

*I'm new to the SDK, and autocomplete shows me `_id()` on a Claude API response. I assumed the underscore meant internal and off limits. Is that right?*

You are meant to call them. In the Anthropic Java SDK, a response property's `_`-prefixed method gives you that property's raw JSON value. The method returns a `JsonField`, from `com.anthropic.core.JsonField`. For the `id` property of a Messages response, with `client` as an `AnthropicClient` and `params` as a `MessageCreateParams`, the call looks like this:

```java
import com.anthropic.core.JsonField;

JsonField<String> id = client.messages().create(params)._id();
```

From the `JsonField` you can find out what the API actually sent, including whether the property was absent, literally null, or provided as a string.